**Q: `Cd(~/code/*)` vs `Cd(~/code/**)` in Claude Code: what does each match? Also, how about `node_modules` at any depth?**

`Cd` rules decide which directories the `/cd` command can move the session to, and the two patterns differ in depth.

`Cd(~/code/*)` matches a directory one level down, such as `~/code/app`. It doesn't match the deeper `~/code/app/src`, and it doesn't match `~/code` itself.

`Cd(~/code/**)` matches `~/code` and any directory under it, but not directories outside `~/code`.

For your last case, `Cd(**/node_modules)` matches any `node_modules` directory at any depth under the current directory. It stops at that directory, so `node_modules/pkg` isn't matched.